Adding an image to a previously image-free Claude prompt, or removing its images, invalidates the prompt cache no matter where in the prompt the change occurs, and a new entry must then be written. Altering how a request sets tool selection through `tool_choice` has the same result. When unexpected misses appear with prompt caching, the consistency check between calls also covers the thinking configuration and the effort setting, `output_config.effort`.